Zscaler Data Security and DLP (data loss prevention) workflows, combined with the Claude Compliance API integration, help administrators strengthen their data protection programs. They do this through detailed analysis of organizational data and activity logs extracted from Claude. The result is faster enforcement action to prevent data loss across multiple exfiltration channels. The Compliance API is available to Claude Enterprise plans and Claude Platform customers, although conversation content is not exposed for the Claude Platform.